A list of data encrypted by the customer's key on Claude Enterprise can't be assumed to hold for Claude Platform. The line between what the customer's key protects and what Anthropic's key still encrypts is drawn by the product. So is the set of features that change or turn off. This product dependence is part of customer-managed encryption keys (CMEK), and it is something to understand before setting the feature up.